**What Claude's citations feature fixes**

Citations, a feature available when giving documents to Claude on Google Cloud's Vertex AI, show the exact material Claude used to generate each part of its response. With the feature off, a user tends to read the response as something recalled from memory or training data. That user cannot verify the information and cannot tell that it is based on specific documents the developer provided.